**I figured preinstalling all our Go tools through the environment would be cleanest, with the agent setting `GOPRIVATE` afterward. Does that order work?**

For modules from unlisted hosts, the order is backwards. In Claude Managed Agents (beta), Go modules named in an environment's `packages` field install before the agent gets a chance to set `GOPRIVATE` or `GONOSUMDB`. Under `limited` networking, a module whose host isn't on Anthropic's list of well-known public module hosts depends on those settings, so install it during the session after the agent sets one. Both settings skip verification against `sum.golang.org`, so use them only for trusted hosts. A `golang.org` module such as `golang.org/x/tools/cmd/goimports@latest` can stay in `packages`, provided `allow_package_managers` is `true`.